Is this customer allowed to use the MCP server being requested? An authorization server has to answer that for every Claude Managed Agents workload authorization grant (an agent JWT, in beta by request) by examining the `resource` parameter of the token request. Anthropic also has to pick an authorization server, and it takes the first one when more than one is named. Both the `resource` value and the list of servers come from the same place, your protected resource metadata.